**Q: My MongoDB vector search results drag along the whole embedding array, and I can't see how well each one matched. How does the Claude RAG example tidy that up?**

It adds a `$project` stage after the `$vectorSearch` stage in the aggregation pipeline. The Claude Cookbook tutorial "How to build a RAG system using Claude and MongoDB" (March 2024) writes it in Python as:

```python
{
    "$project": {
        "_id": 0,
        "embedding": 0,
        "score": {"$meta": "vectorSearchScore"},
    }
}
```

Setting `_id` and `embedding` to `0` excludes those two fields, which the later steps of the tutorial don't need. The `score` entry adds the vector search score to each result through `{"$meta": "vectorSearchScore"}`.